Dynamic workflows give a Claude Managed Agents (beta) agent a way to orchestrate through code. The agent writes a workflow, a program that runs many agents in phases and combines their results, and the server executes it in the background as a single workflow run. The agents in the run are either defined by the workflow or picked from a list that you supply. You track the run by its phases, and each of its threads is readable. Workflows are enabled by default with the `multiagent_20261001` type, which Amazon Bedrock doesn't offer.